An IT administrator named Gareth has been told that forty engineers will start using Claude Code next month. Until now each early adopter configured things on their own, and Gareth wants to handle configuration and rules for the group. For introducing Claude Code across a team, the area to look at is Claude Code administration, which covers managed settings and policy.

Other tools address neighboring needs. Skills let anyone on a team run a saved prompt as a `/command`, and the CLAUDE.md file records conventions so each session starts with them, but those make prompts and project context repeatable. Managed settings and policy fall under administration. When finance asks Gareth how the work is billed on the company's plan, that question belongs to the Claude Code costs and usage material instead.